**Q: I'm upgrading my app from an older Claude model to a current one (Claude 4.6 or later). Where do I start with my prompts?**

Start by making them specific. When you migrate prompts from earlier Claude generations to current models, spell out the behavior you want and describe exactly what should appear in the output. Read each prompt and ask whether it states the result you expect or only hints at it. A line such as "write up the results" leaves the content open. A migrated version names what you want to see, for example: "Summarize the test results in three paragraphs, then list each failing test with its likely cause." Wherever you have a particular output in mind, put that description into the prompt itself.